Right after a release, a mobile game studio's failure-ratio graph jumps from empty to the alert level and then stays perfectly flat. Marcus, the developer who shipped the release, assumes he broke something and starts preparing an apology.

The `incident-investigate` checklist in Anthropic's claude-tag-oncall plugin offers another explanation under "New metric vs new behaviour". A ratio that steps from nothing to the alert level exactly at a deploy, and then holds flat, may be new instrumentation. In that case the new build is counting failures that the old build produced silently, so the measurement is new while the behaviour is not.

The check is to look at whether the metric had any data before the rollout. The checklist says to do this before calling the change a regression. If Marcus finds no earlier data points, the step alone does not show that his release caused the failures.